**Q: An MCP tool's structured result has to be a JSON object, right? I want to return just a number.**

A: That rule predates SEP-2106, a Model Context Protocol (MCP) proposal created 2026-01-06 and now Final. Under it, a tool result's `structuredContent` field can hold any valid JSON value that conforms to the tool's `outputSchema`, the JSON Schema describing the tool's output. That covers:

- Objects: `{ "key": "value" }`
- Arrays: `[1, 2, 3]` or `[{ "id": "abc" }, { "id": "xyz" }]`
- Primitives: `"string"`, `42`, `true`, `null`

Your number is fine, with one condition. Clients written before SEP-2106 may reject non-object values, so a server that returns array or primitive `structuredContent` MUST also emit a `TextContent` block containing the serialized JSON. Older clients can fall back to that text.